**New to this API, sorry. What states can a Claude Academy enrollment be in, and can I write an exhaustive switch over them?**

An enrollment from the Admin API reports how far the member got in `status.type`, which has four values today:

| Value | Meaning |
| --- | --- |
| `enrolled` | Signed up, with no lesson started or quiz taken on Claude Academy |
| `in_progress` | Has started a lesson or taken a quiz |
| `completed` | Finished the course; this status is final |
| `withdrawn` | Withdrew from the course |

Your switch needs a default branch, because Anthropic can add statuses. Count any value you don't recognize as not completed. For a completion report, testing whether `status.type` equals `completed` handles future values correctly.